**Which header does a multiagent setup need?**

Turning on delegation to subagents in Claude Managed Agents (beta) takes a `multiagent` block in the agent's config and no header work from an SDK user. The Python SDK example below creates a coordinator without specifying any header:

```python
agent = client.beta.agents.create(
    name="Research assistant",
    model="claude-opus-5-6",
    system="Delegate independent sub-questions to copies of yourself. Start a workflow run when dozens of sources need reading.",
    multiagent={"type": "multiagent_20261001",
                "subagents": {"type": "enabled", "predefined_agents": [{"type": "self"}]},
                "workflows": {"type": "enabled"}},
)
```

Calls under `client.beta.agents` and `client.beta.sessions` already carry the required beta header, which the SDK adds for you. Its value is `managed-agents-2026-04-01`, and there is no multiagent-specific header to add on top of it.